**The two-store pattern: fresh store plus `read_only` original**

The two-store pattern handles a Claude Managed Agents memory store (beta) that has grown beyond its useful scope. A session attaches a fresh store, which receives new content, and attaches the original with `read_only` access. The agent is then able to read from either store, while its writes go only to the fresh one.